**Q: My nightly job just wants Claude usage "up to the latest day you have." Do I need to work out an end date myself each run?**

You don't. In the Claude API's Get Activity Summaries endpoint (`GET /v1/organizations/analytics/summaries`), `ending_date` is optional. When you omit it, it defaults to the most recent available day + 1. Because the end of the range is exclusive, the last entry then covers the most recent available day.

If you do set `ending_date`, send a UTC date in YYYY-MM-DD format that is at most today. Data typically arrives with a 1-day lag and may be revised by a few percent over the following days. Your organization needs a Claude Enterprise plan, and the job's API key needs the `read:analytics` scope.